Anti-laziness prompting refers to instructions that push Claude to be more thorough or to use tools more aggressively. Previous models needed such instructions. Claude 4.6 models are more proactive, and they might overtrigger on the same wording, responding to it more strongly or more often than intended. When migrating a prompt from an earlier generation, reduce this guidance.